**Two checks before calling a reporting endpoint on Claude Models on Google Cloud (Anthropic managed)**

Before a script pulls cost figures from Claude Models on Google Cloud (Anthropic managed), check the address it uses and the role it holds. The address has to omit the workspace, because cost, usage, rate limit, and workspace endpoints, along with the Activity Feed and the beta Safety Cases API, all use the base URL without the workspace. As for the role, two of the three predefined IAM roles don't allow usage, cost, or Safety Cases API calls. The one that does is `roles/claude.admin`.